"EFS and Enterprise Data Controls terms" is the name of a single set of terms on Claude Platform, and accepting it grants both offerings. Enterprise Frontier Safeguards (EFS), in beta, is Zero Data Retention for eligible organizations, with data written to a bucket they own. Enterprise Data Controls lets an organization use a customer-managed key or turn off Anthropic Human Review on Anthropic-managed storage. An Organization Admin accepts from the Programs page in the Claude Console once Anthropic confirms eligibility. Acceptance gives EFS access only to organizations that don't process protected health information (PHI).